# How to switch off an organization's API key for a while

When a key in your organization should stop working for now and may be needed again later, use the Claude API's Disable API Key endpoint. It sits among the beta organization endpoints, and its effect is reversible: the key stays off until someone enables it again.

**1. Find the key's ID.** The endpoint identifies the key by `api_key_id`, a string path parameter. An API key ID looks like `apikey_01BcDeFgHjKmNpQrStUvWxYz`.

**2. Build the URL.** Put the ID into this path and use the POST method:

```
POST /v1/organizations/api_keys/{api_key_id}/disable
```

**3. Send the request.** The POST carries no body. With curl, and with the target key's ID in `API_KEY_ID`, the call is:

```bash
curl https://api.anthropic.com/v1/organizations/api_keys/$API_KEY_ID/disable \
    -X POST \
    -H 'Content-Length: 0' \
    -H 'anthropic-version: 2026-10-21' \
    -H "Authorization: Bearer $ANTHROPIC_API_KEY"
```

Two variables appear here, and they play different roles. `API_KEY_ID` names the key being turned off, while `ANTHROPIC_API_KEY` is the credential that authorizes this call. The `anthropic-version` header is an optional string for this endpoint, and the command above sets it to `2026-10-21`.

**4. Expect traffic on that key to fail.** Disabling moves the key's `status` to `inactive`. Any request that presents the key is refused, and that continues until the key is enabled again. Check which applications depend on the key before you run the command, because their calls will be refused too.